Reza's script loops over a list of subsidiaries and fetches each one's Plugins from the Claude API. One row fails with a 400, and two fail with a 404.

The script calls List Plugins (`GET /v1/organizations/plugins`) with `organization_id`, the query parameter that names the organization to read. A 400 means that the value is neither a UUID nor an `org_`-prefixed ID, so Reza should fix that row's format. A 404 is returned in three cases:

- The organization is not a child of the key's parent organization.
- The Plugins API is not available there. It serves Claude Enterprise only, not Claude Platform (Claude Console) organizations or those with HIPAA readiness enabled.
- The key may pass only its own organization's ID, and another was given.

Reading a child requires a `read:org_audit` or `read:compliance_org_data` key created for all of the parent's linked organizations.